**Q: I'm looking for something in Anthropic's repos about adding AI features to Zoom meetings. Is there anything like that?**

Yes. Anthropic's knowledge-work-plugins repository on GitHub has a Zoom plugin in its partner-built folder, and that plugin's general skill contains a use-case guide titled "AI Integration". The file is `partner-built/zoom-plugin/skills/general/use-cases/ai-integration.md`.

The guide is about building real-time AI features for Zoom meetings. It explains how to connect AI/ML capabilities to a meeting using real-time media streams, and it names four purposes for doing so: live transcription, sentiment analysis, meeting summarization and intelligent automation. The Zoom plugin itself is a Claude plugin for planning, building and debugging Zoom integrations.